Priya is planning a surprise party for her father and has a long Claude conversation full of venue comparisons. She wants her two brothers to read it. Her family forwards everything to the big group thread, though, and her father is in that thread.

The way she shares matters here. When a Claude chat is shared with a public link, anyone with the link can view the chat snapshot, which is the copy of the conversation made at sharing time. If a brother forwarded the link, every relative who received it could open the party plans.

Claude has a separate option that fits better: sharing a chat with specific people. With it, Priya invites only certain people by email, in this case her two brothers. The public link suits conversations that she is happy for any link holder to read.